# Pairing Session: Which Strings Must Match Between SPIRE and Anthropic?

*Two engineers are connecting SPIRE, the reference implementation of the SPIFFE identity standard, to the Claude API through Workload Identity Federation.*

**Ravi:** I have three URL-like strings in front of me and keep mixing them up.

**Lena:** Take them one claim at a time. The workload's token is a JWT-SVID, a signed JSON Web Token. Start with the server config.

```text
server {
    trust_domain         = "prod.example.com"
    jwt_issuer           = "https://oidc-discovery.prod.example.com"
    # ...
}
```

**Lena:** SPIRE writes `jwt_issuer` into the `iss` claim. The federation issuer we register with Anthropic has an `issuer_url`, and the two must match. We use `discovery` mode, so that value is the public URL of our discovery endpoint.

**Ravi:** Anthropic requires `iat` as well. Where do I set it?

**Lena:** Nowhere, because SPIRE adds `iat` on its own.

**Ravi:** The second string starts with `spiffe://`.

**Lena:** That is the workload's SPIFFE ID, a stable URI in the form `spiffe://<trust-domain>/<path>`. It arrives as `sub`, and we write the federation rule to match it.

**Ravi:** And the audience? The server config above doesn't mention it.

**Lena:** The Workload API requires the caller to name `aud` at fetch time, so it lives on the workload side. With spiffe-helper it goes in `jwt_audience`, and a direct caller passes it to `FetchJWTSVID`.

**Ravi:** Should staging get a different audience?

**Lena:** No. For the Claude API it is `https://api.anthropic.com` in every case, and the federation rule's `audience` matcher holds that same string.